Overlapping cost bands between adjacent Claude tiers showed up in one measured program. The top tier at low effort was drawn twice, costing about 0.8× and about 1.5× the per-run cost of the mid tier at medium effort, and it solved more cases both times. Tier order thus cannot be trusted to give cost order. Two limits apply: the mid-tier cell was a single draw, and it failed the quality floor, so a bottom-up sweep would have escalated anyway. The data shows overlap and not an observed miss.